**A profile field that blocks customer billing**

Your request bills a customer, the profile is linked to that customer's organization, and the Claude API still refuses it. If Anthropic has limited your organization to billing customers, look at the user profile's access type next. In Claude Platform OAuth linked billing (beta) it has to be `passthrough`, which you set by updating the profile with `"access_type": "passthrough"`. Allow about 10 minutes for the update before judging the result. With any other value, the request can fail with `403 linked_billing_required`.